The `go install` route for Anthropic's `ant` CLI works from source and needs Go 1.26.11 at minimum.

```bash
go install github.com/anthropics/anthropic-cli/v2/cmd/ant@latest
```

The resulting binary lands in `$(go env GOPATH)/bin`. If that directory is missing from your `PATH`, append it:

```bash
export PATH="$PATH:$(go env GOPATH)/bin"
```

After that, `ant` can be used to sign in for local development with Claude Managed Agents (beta) on the Claude API.